`client.open_telemetry` exposes the OpenTelemetry configuration of an existing Anthropic Python SDK client. Python's `**` operator can unpack it into a new dict, so one setting changes while the remaining ones carry over. This is the starting point for `with_options()` overrides, which replace the whole option with whatever dict they receive.

```python
settings = {**client.open_telemetry, "conversation_id": "conv_42"}
tagged_client = client.with_options(open_telemetry=settings)
```